**Decision guide: which default categories apply to a launch?**

The launch-review skill in the product-legal plugin of Anthropic's claude-for-legal repository walks the team's own review framework. Only when the team has none does it fall back on an 8-category default. Each of the first six categories pairs a key question with a condition under which it is skipped automatically.

**Are there customer-facing changes?** If not, skip category 1, contractual commitments. Otherwise ask whether the launch conflicts with any customer-facing promise, such as the ToS, an SLA or marketing.

**Does any data change?** With no data changes, category 2, privacy, drops out. Otherwise look for new data collection, a new purpose or new sharing.

**Is it UI-only with no backend change?** Then category 3, security, is skipped. Otherwise check for new attack surface, new data at rest or new access patterns.

**Are there new dependencies or user-generated content?** Category 4, IP, is skipped only when both are absent. It covers third-party code or content, the open-source license check, and outputs that could infringe.

**Are new external parties involved?** If none are, skip category 5, third-party, which asks about a new vendor, partner or integration.

**Do users, sectors and jurisdictions match the existing product?** When all three match, category 6, regulatory, is skipped. Otherwise ask whether the launch touches a regulated sector, audience or jurisdiction, and research the regimes that apply.

The skill treats these categories as stable framing concepts. Within each one, Claude is told to research the regulatory regimes for the product's sector, audience and jurisdictions before calibrating severity, since what blocks in one jurisdiction or sector may be routine in another.